Duplicating and editing posts, templates and pages in beehiiv is the subject of seven tools available to Claude. Two carry duplicate in their names, `duplicate_post` and `duplicate_post_template`. Five carry edit: `edit_page`, `edit_post`, `edit_post_content`, `edit_post_template` and `edit_post_template_content`. Posts and post templates each have a separate tool whose name ends in content. The integration that supplies this group is the beehiiv connector in the Claude marketplace.